# Exercise with solution: encode Claude token counting support as a lookup table

**Task.** Token counting estimates a message's input tokens before it goes to Claude. Write a Python function that says whether a platform can count tokens for a given model on the Messages API. The strings are the program's own display labels and are never sent to an API.

**Solution.**

```python
ALL_MODELS = {
    "Claude API",
    "Amazon Bedrock",
    "Claude Platform on AWS",
    "Claude Models on Google Cloud (Anthropic managed)",
    "Claude Models on Google Cloud (Google managed)",
    "Microsoft Foundry",
}

BEDROCK_RUNTIME_MODELS = {
    "Claude Opus 4.6",
    "Claude Opus 4.5",
    "Claude Sonnet 4.6",
    "Claude Haiku 4.5",
}

def can_count(platform: str, model: str) -> bool:
    if platform in ALL_MODELS:
        return True
    if platform == "Amazon Bedrock (bedrock-runtime)":
        return model in BEDROCK_RUNTIME_MODELS
    return False
```

**Why one special case is enough.** Seven platforms offer token counting, and six of them support all models. Amazon Bedrock (bedrock-runtime) alone is confined to a short list.

**Why the match must be exact.** A test such as `platform.startswith("Amazon Bedrock")` would merge two entries that differ. For Claude Opus 5.6, Amazon Bedrock yields `True` because it covers all models, while bedrock-runtime yields `False` because its support ends at Claude Opus 4.6, Claude Opus 4.5, Claude Sonnet 4.6 and Claude Haiku 4.5.

**Why Google Cloud needs no branch.** The Anthropic managed and Google managed offerings give identical answers, since each counts tokens for the Messages API on all models.

**What the table leaves out.** Data handling is a separate question from platform coverage, and it attaches to an endpoint. `/v1/messages/count_tokens`, which counts tokens ahead of a request, is HIPAA eligible and also eligible for zero data retention, with restrictions for Covered Models.